Officer appointments, equity grants, bank authorizations, intercompany arrangements and contract approvals above the officer threshold are board actions that get approved by unanimous written consent rather than at a meeting. That is the view set out in the written-consent skill of the corporate-legal plugin, part of Anthropic's anthropics/claude-for-legal repository on GitHub, which holds that no meeting is needed for most routine approvals by a board.